**`mcp-publisher login http azure-key-vault`**

`mcp-publisher login http azure-key-vault` logs in to the official MCP Registry (in preview) by HTTP authentication, using an ECDSA P-384 key from Azure Key Vault named by `--vault` and `--key`:

```bash
mcp-publisher login http azure-key-vault --domain="${MY_DOMAIN}" --vault "${MY_KEY_VAULT}" --key "${MY_KEY_NAME}"
```

On a first attempt it prints the "Expected proof record", `v=MCPv1; k=ecdsap384; p=${PUBLIC_KEY}`, which goes into `./mcp-registry-auth`. After that file is hosted at `/.well-known/mcp-registry-auth` on your domain, run the command again to complete the login.